**Q: Which activity logs a domain ownership check, and how is the check done?**

That is `claude_directory_domain_checked`, returned by the Compliance API at `GET /v1/compliance/activities`. It records a check of whether an organization controls a domain name it added, which is separate from the organization's email domains. The `domain` field gives the name that was checked, `result` says what the check found, and `method` says how the name was checked. `method` is either `dns_txt`, meaning the check looked for a DNS TXT record for the domain name, or `unspecified`. An abridged record:

```json
{
  "type": "claude_directory_domain_checked",
  "domain": "example.com",
  "method": "dns_txt",
  "result": "proven"
}
```